To decide whether users may bring cookies and site data from another browser into the Claude desktop app's built-in browser, a Team or Enterprise organization opens **Organization settings > Capabilities**. The control is hidden whenever **Built-in browser** is off, and desktop apps that are already running may need up to an hour to pick up a new value. Listed under **Built-in browser**, it is named **Import cookies from other browsers**.